**Q: What do I actually get back from the org-planning skill? I need deliverables, and I'd like to know whether it points out problems too.**

The org-planning skill in the human-resources plugin of anthropics/knowledge-work-plugins tells Claude to produce three kinds of output: org charts, headcount plans with cost modeling, and sequenced hiring roadmaps. The org charts are specified as text-based. A sequenced roadmap puts hires in order, which matches the skill's question of which hires are most critical. On problems, the skill instructs Claude to flag structural issues, and it names two examples: single points of failure and excessive management overhead. Its instructions therefore cover both drafting the plan and calling out weaknesses in the structure.